Four hours into a session, a C# screenplay-budgeting agent receives the API's condensed recap of the work so far. The developer wants the next request to carry that recap and nothing older.

The recap is a `compaction` block from compaction at a token threshold, which message threads (beta) support in one form of the `compact_20260112` edit on the Claude API, Claude Platform on AWS, and Claude in Microsoft Foundry. The SDK thread helper would resend the earlier messages or stop using `thread`, so the application does this itself:

1. Confirm that the block's `content` is not `null`.
2. Take `thread.Params` and set `messages` to a single `assistant` message containing only the block.
3. Start a new thread from those params.

Check `stop_reason` too. If it is `"refusal"`, the helper has taken back the messages given to that call, so include them in the next request.